**Installing developer tools at a large firm can be painful. How did PwC get trainees set up with Claude Code?**

PwC reduced the setup to a single-line script that people could run to get everything installed. Partner Ussama Baggili explained to Anthropic that installing Claude Code can be complex if there are restrictions on package installations, and he was concerned that people who hit install problems might not feel the benefit of the tool. Baggili said PwC had already taken down the installation barriers, dealt with the security hurdles and made the process as frictionless as possible. His goal was for trainees to do more with Claude Code immediately: "Not tomorrow, not next week."